Putting the Claude app on a Mac can be done in either of two ways: by running a standard macOS installer package, or by dragging and dropping the app into place. Each method has its own file format for Claude Desktop for macOS. Drag-and-drop installation comes as a `.dmg`, while the installer package, the enterprise recommendation, comes as a `.pkg`.